**Letting the Claude API renew an expired MCP OAuth token**

The Claude API can obtain a new OAuth access token for an MCP (Model Context Protocol) server once the stored one expires. For that, supply a `refresh_token` of at most 8192 characters, the `token_endpoint` URL of at most 2047, a `token_endpoint_auth` setting and a `client_id` of at most 1024. Check the client ID before sending it, since it can't be changed after the credential is created. All four belong in the optional `refresh` object of an `mcp_oauth` vault credential, created with the beta endpoint `POST /v1/vaults/{vault_id}/credentials`.